**Safari Web Inspector and the Claude Office add-in on macOS**

Safari Web Inspector is the tool that the debug command of Anthropic's `claude-for-msft-365-install` plugin uses to inspect the Claude Office add-in on a Mac. It attaches only after three settings, which the command calls gates, are open. Gate 1 is Office developer extras, gate 2 is the Safari Develop menu, and gate 3 is the macOS Developer Tools allowlist, which applies on Sonoma and later. The command singles out the allowlist in bold: "Gate 3 is the one everyone misses."